Developers at a logistics company complain that Claude Code cloud sessions sit for minutes before doing anything, and that resuming an old session is just as slow. The platform engineer, Wei, runs a self-hosted environment (public beta on Team and Enterprise plans) where every runner, the process that executes sessions on company infrastructure, starts on an empty disk.

One cause of such delays is a fresh clone. On a fleet that starts each runner on an empty disk and has no `checkout` hook, the runner clones the session's repositories afresh before it starts Claude Code. A session that resumes on an empty disk waits for the same clone again, which matches both complaints.

Wei can see how long starts take by watching this runner metric:

```text
claude_code_self_hosted_runner_session_init_duration_seconds
```

A pre-warmed checkout skips the clone. If a `checkout` hook were in use, it would run in place of the runner's clone.